To retrieve a list of the events in a particular session thread through the Claude API, a developer needs two identifiers: the ID of the session and the ID of the thread. Both are placed in the URL path of a GET request that ends in `/events`:

```
GET /v1/sessions/{session_id}/threads/{thread_id}/events
```

The Claude API's beta sessions reference names this operation List Session Thread Events.